To allow a Claude Code plugin marketplace that lives in a repository, identify the repository and, if needed, narrow it down. A branch, tag, or commit SHA goes in `ref`, and the location of the marketplace file inside the repository goes in `path`. The required identifier depends on the type: `repo` for `github`, `url` for `git`. Entries like these belong in the managed `strictKnownMarketplaces` array:

```json
{ "source": "github", "repo": "acme-corp/plugins", "ref": "main", "path": ".claude-plugin/marketplace.json" }
```

```json
{ "source": "git", "url": "https://gitlab.example.com/tools/plugins.git", "ref": "production" }
```